# Questions and answers: the OIDC settings for an Amazon Bedrock proxy in Claude Desktop on 3P

These answers apply to identity provider sign-in in Claude Desktop 2.7032.0 or later, deployed on 3P (third-party inference). Users sign in with an OpenID Connect provider, and the app sends their token to a proxy that calls Amazon Bedrock with its own AWS credentials.

**Which fields does `inferenceIdpOidc` accept?**
It accepts the same fields as `inferenceGatewayOidc`, the key used by the gateway provider. The application in your identity provider is registered the same way as well.

**Can users skip the browser?**
With Microsoft Entra ID, yes. Setting `inferenceIdpAuthFlow` to `broker` moves sign-in to the OS identity broker. The option is limited to Entra ID, so an Okta deployment can't use it.

**Does `broker` affect developers who use Claude Code in the terminal?**
Yes. Under the `broker` flow, Claude Code in the terminal can't use the proxy until you allow browser sign-in, and those steps include how to add a redirect URI.

**When is a second redirect URI needed without `broker`?**
Three conditions apply together: the configuration is managed from the Enterprise Admin Console, developers sign in to your organization from Claude Code in the terminal, and the flow isn't `broker`. Add the URI before those developers use Claude Code 2.1.336 or later.

**What token arrives at the proxy?**
By default, the OIDC ID token. The proxy must verify that the token's `aud` (audience) equals your `clientId`.

**What if the proxy validates OAuth access tokens?**
Set `bearerTokenType` and `scopes` inside `inferenceIdpOidc`.